A procurement manager at a logistics company is reviewing which Claude features his staff can count on. Dispatchers have asked to pass their homemade Claude add-ons to one another, and he has two questions: is this a finished release, and does the company's plan include it?

The feature is plugin sharing, which lets a user share a plugin that they uploaded or created with specific people in their organization. According to Anthropic's Claude changelog entry "You can now share plugins," it is generally available on Team and Enterprise plans in Claude apps.

His check is therefore short. If the company's account type is Team or Enterprise, the plan includes plugin sharing in Claude apps. He should also look at the organization's skill sharing setting, because sharing plugins with people follows that setting.